A fall from mean F1 0.827 to 0.489 followed a single step down in effort, from `medium` to `low`, for Claude Opus 5.5 alone, which had scored 0.850 at `high`. On the same search for planted defects, a different model lost only 1.8 points over the whole distance from `high` to `low`. That steadier model was Claude Fable 5.1, and it was expensive: $716 USD per run at `high`, for a 2.0-point lead over the $200 USD `medium` run of Claude Opus 5.5. The test was Anthropic's internal defect-search benchmark on Claude Managed Agents.